**Python SDK: where does the role text go when I call Claude Opus 5.6?**

Pass it in the `system` parameter of `client.messages.create`. In the Anthropic Python SDK that parameter sits alongside `messages`, while the user's question goes in the `messages` list:

```python
import anthropic

client = anthropic.Anthropic()

message = client.messages.create(
    model="claude-opus-5-6",
    max_tokens=1024,
    system="You are a helpful coding assistant specializing in Python.",
    messages=[
        {"role": "user", "content": "How do I sort a list of dictionaries by key?"}
    ],
)

print(message.content)
```

The string `claude-opus-5-6` is the model ID for Claude Opus 5.6, and the reply is available in `message.content`. The one sentence in `system` assigns Claude a role, which focuses its behavior and tone for your use case.